A developer building a reading tool for city council meeting packets has a PDF prepared as a Java object, `doc`. He wants to send it with a one-line instruction, but until now he has only passed plain strings to `.addUserMessage(...)`.

Document input in the Claude Java SDK uses a user message made of content blocks. His `doc` is a `DocumentBlockParam`, and it gets wrapped with `ContentBlockParam.ofDocument(doc)`. The instruction becomes a `TextBlockParam` wrapped with `ContentBlockParam.ofText(...)`. Both go in one list to `.addUserMessageOfContentBlockParams(...)` on the `MessageCreateParams` builder:

```java
import com.anthropic.models.messages.ContentBlockParam;
import com.anthropic.models.messages.TextBlockParam;

.addUserMessageOfContentBlockParams(List.of(
    ContentBlockParam.ofDocument(doc),
    ContentBlockParam.ofText(TextBlockParam.builder().text("Summarize this").build())))
```

The meeting packet and the request to summarize it then travel in the same user message.